Tier 4 of the Claude for Manufacturing access ladder, a read-only database view or replica, carries two repercussions. The first is technical: vendor upgrades change schemas silently, so nothing errors and the query just returns the wrong thing or nothing. The second is commercial: some ERP vendors treat direct schema access as support-voiding. On that second point the ladder says to ask the customer to confirm their position and not to assume it, because the commercial risk is theirs.